# Decision guide: propose, leave blank, or report a limit

Anthropic's small-business plugin includes `crm-autopilot`, a skill that reads and writes Salesforce records through the Headless 360 connector. The cases below give the response the skill sets for Claude when linking records or meeting a boundary.

| Situation | What the skill calls for |
|---|---|
| Someone on the email or meeting is not on the opportunity | Propose adding the person; never add silently |
| A contact's email domain matches exactly one Account | Propose that Account |
| The domain matches no Account | Leave the company blank and say so |
| The domain matches several Accounts | Leave the company blank and say so |
| A field the owner cannot edit in Salesforce needs changing | Report the error as an access limit, not as a plugin failure |
| A record is to be deleted | Not possible, since no delete operation exists |

**When the question is a link.** Two kinds of association are involved. A person joins a deal through `OpportunityContactRole`, the Salesforce object that connects a contact to an opportunity. A person's company is `AccountId`, a field on the contact. In both cases Claude's part is to propose the link, and for the company it does so only when a single Account matches the domain.

**When the question is a boundary.** Writes go through the connector's `dispatch` tool, which runs as the signed-in owner, so the skill has no way around that user's own access. Whatever the owner is barred from editing in Salesforce is equally closed from the skill. Deletion is a different kind of limit: the Salesforce path offers no operation for it, and the skill's reference file remarks that the skill never wanted one.